"With Sonnet 4, the thing we built began working in a way it never had before," said Zach Bai, Head of Product Engineering at Warp. He was describing the company's terminal agent, which became able to write code, run tests, review diffs and debug across a codebase. Its earlier strengths had been "shallow but broad" jobs like syntax help, CLI navigation and translating natural language commands. Warp's team tied the jump to the arrival of Claude Sonnet 4.